**Genuine requests failing right after a key change**

For roughly a minute after the key changes, an AI security server that trusts only the new value can turn away real Inference hooks requests from Anthropic. Those requests were signed with the old value, and so were any in flight at the moment of the change. The remedy for the server, which is the verdict service a Claude Enterprise organization runs (the feature is Enterprise-only), is to check against old and new together while the change settles. The event behind this is rotation of the signing secret, an immediate cutover that leaves stragglers.